**Seeing events from before you connected**

An event stream in Claude Managed Agents (beta) delivers only what is emitted after it opens, so it can't show earlier activity. When you need the complete record of a session, request its past events instead. In Python:

```python
events = client.beta.sessions.events.list(session.id)
for event in events.data:
    print(f"[{event.type}] {event.processed_at}")
```

Every printed line pairs an event type with that event's `processed_at` value. The method that retrieves this full history is `client.beta.sessions.events.list`.